**Our app is drowning in Zoom WebSocket events. How do we cut the noise?**

Three remedies are suggested in the WebSockets event reference of the Zoom plugin, a partner-built Claude plugin in Anthropic's knowledge-work-plugins repository. The first is to subscribe selectively, meaning you subscribe only to the events you need. The second is to filter in the handler, where your code drops events that don't match your criteria. The third is to use multiple subscriptions, so that different events are routed to different handlers. Subscriptions are configured in the Zoom Marketplace app under Feature → Event Subscriptions, while handler filtering happens in your own message listener. The reference illustrates the second option with code that processes meeting events only for specific hosts.